Two columns sit side by side in a planning spreadsheet for a vulnerability-triage service, one for Claude Fable 5.2 and one for Claude Mythos 5.2. The developer has left the second column's price and limits blank, expecting to fill in different numbers.

She can copy the first column across. Claude Mythos 5.2 is the same model as Claude Fable 5.2, with matching specifications and matching pricing. What sets it apart is who may use it: only organizations that have passed one of Anthropic's verification programs, the Cyber Verification Program being one example. If her company wants Claude Mythos 5.2, the route is to pick the verification program that covers its use case and apply to that program.